# Code review: the two summarization calls in InstantCompactingChatSession

This review covers two methods of the Python class `InstantCompactingChatSession` from the Claude Cookbook's session memory compaction recipe, where `MODEL = "claude-sonnet-4-6"`. Both methods produce the session memory, a summary that later replaces the conversation. `SESSION_MEMORY_PROMPT` holds the compaction instructions, and the helper `add_cache_control` places `cache_control` on the last user message for prompt caching.

**First summary, in `_create_session_memory`:**

```python
compaction_messages = [{"role": "user", "content": SESSION_MEMORY_PROMPT}]
response = client.messages.create(
    model=MODEL,
    max_tokens=5000,
    system=self.system_message,
    messages=add_cache_control(messages) + compaction_messages,
)
```

The placement of the instructions is deliberate. The system prompt is identical to the main chat's, and the compaction instructions arrive last as a user message, which lets this background call share the prompt cache with the chat.

**Later summaries, in `_update_session_memory`:**

```python
response = client.messages.create(
    model=MODEL,
    max_tokens=5000,
    system=self.system_message,
    messages=new_messages + compaction_update_messages,
)
```

Here `new_messages` contains only what was added since the last summary. `compaction_update_messages` is a single user message that joins `SESSION_MEMORY_PROMPT`, the existing memory and the sentence "Return the entire session memory with updates to reflect new messages."

Two review comments apply to the update path.

1. *No prompt caching.* Unlike the first call, this one does not pass its messages through `add_cache_control`. A developer who wants caching here substitutes `add_cache_control(self.messages)` for `new_messages`.
2. *Full regeneration.* Each update asks for the whole memory again. The recipe does this for demonstration, and in practice a developer may prefer to change the memory through a file edit.